A ski school closes for the summer and types 0 into the monthly limit for its lesson-feedback writer. The developer sees every request refused and wonders why the school got no warning message.

This is the expected result under Linked billing, the beta Claude Platform OAuth feature that bills the app's usage to the school's Claude organization. A spend cap of $0 USD is the smallest allowed. It refuses every request from the app, and Anthropic sends no cap emails for it.

When winter returns, an Admin or Billing member can enter a higher cap on the Linked platforms page. The Claude Console takes whole dollars and has no practical maximum once the app is live. For any cap other than $0, Anthropic emails the school's Admin and Billing members at 80 percent of the cap and again at the cap.